**Questions and answers: synthesis skills in the Private Equity plugin for Claude**

*Which skills come with the plugin?*
The Claude marketplace listing for the Private Equity plugin names deal-sourcing, deal-screening, dd-checklist, dd-meeting-prep, ic-memo and ai-readiness. The abbreviation "dd" means due diligence, and "ic" means investment committee, the body that considers a private equity (PE) deal for approval.

*What does ic-memo write?*
It drafts a structured investment committee memo for PE deal approval. The listing calls the result "a professional IC-ready document."

*What goes into that memo?*
Three kinds of material are synthesized: findings from due diligence, financial analysis and the terms of the deal.

*What question does ai-readiness answer?*
It addresses where, across a portfolio, AI offers the highest leverage. The skill scans for those opportunities and produces a ranking of where to deploy the time of operating partners.

*What does ai-readiness read?*
Its inputs are quarterly updates and financials, taken in across multiple portfolio companies.

*How do the two skills differ?*
Both draw several inputs into one result, but the subject and the decision are different. The ic-memo skill concerns a deal awaiting approval, works from diligence findings, financial analysis and deal terms, and yields a memo for the committee. The ai-readiness skill concerns a set of portfolio companies, works from their quarterly updates and financials, and yields a ranking that guides where operating partners spend their time.